**Keeping a Claude Code variable across terminal sessions on macOS, Linux or WSL**

To have a variable present in every terminal session where you run Claude Code on macOS, Linux or WSL, put its assignment in a shell startup file: `~/.bashrc`, `~/.zshrc`, or whichever profile file your shell uses. The line to add is an `export` statement:

```bash
export API_TIMEOUT_MS="1200000"
```

When one session is all you need, skip the file, enter that line at the prompt, and then launch `claude`. The assignment has to come before the launch.